**Thinking of renaming our EFS bucket through a stack update now that everything passes. Safe?**

No. Once "Test setup" has passed for an Enterprise Frontier Safeguards (EFS) bucket, changing `BucketName`, `OrganizationId` or `UserProfileId` cuts off Anthropic's access to that bucket.

For updates in general, rerun your `aws cloudformation deploy` command with its `--parameter-overrides` part included. A parameter you leave out keeps the value it already had, even when the template file carries a different one.

The fix for a wrong `RoleDigest`, the 20-character value in the stack and role names, applies to the period before "Test setup" has passed: delete the stack and its unused bucket, then deploy again.